An IPv4 range broader than `/8`, or an IPv6 range broader than `/32`, can't be added to a Claude organization's IP allowlist through the beta Admin API endpoints. Additions and removals share one budget of 450 per request, so adding 300 ranges while removing 200 is too much for a single write. The whole list tops out at 1,000 ranges. These allowlist limits don't force out what is already there: an existing oversized range or list can remain.